**Q: Our Windows profiles don't keep DPAPI keys between sign-ins, so people retype the Claude Desktop API key every time they log in, and some of them don't even have it. Better way?**

Deliver the key through managed configuration. Claude Desktop on third-party (3P) never stores a managed API key in the `configLibrary/` files and never encrypts it, so it can't become unreadable the way a key saved in the in-app configuration window can. That removes the need to enter it at each sign-in on profiles that drop the user's DPAPI keys.

For users who don't have the key, use managed configuration or send them an exported **JSON config** file to import. Wherever users do type a key in, keep it somewhere they can get it again.